Not every role in a Claude Enterprise organization needs the same model setup. If one custom role calls for something other than the organization-wide default, an admin can give it a different default model and a different limit on effort level. The feature behind this is per-role model access and effort caps, and it allows, for example, capping the effort level a role uses for its routine work.